**A script in a sandbox tries to redeem a refusal's credit**

Imagine a script that calls Claude from within a sandbox whose networking is limited. One model refuses, and the script retries on another model with the credit token from the refusal. Fallback credit, which is in beta on Claude Platform, won't redeem a token sent from that environment. The script needs to strip the token and send the request again. The rejection that it receives first is a 400 error: `fallback_credit_token: cannot be redeemed from a sandbox with restricted network access; retry without it`.